**Q: A colleague told me that in the Claude Cookbooks content policy guide, Claude isn't the one issuing the final verdict. Did I hear that correctly?**

You did. In "Content Policy Enforcement with Claude", a deterministic rule engine produces the verdict, with a full audit trail. Claude has two other jobs in the design: it compiles policy prose into validated JSON rules, and it extracts typed fields from each piece of content, both text and images. The purpose is to turn a written content policy into rules a program can enforce. The guide covers ad creatives, marketplace listings, and community content, and it sits in the `capabilities` directory of anthropics/claude-cookbooks.